**Decision guide: gaps and doubtful data in an earnings-preview-single run**

The earnings-preview-single skill, part of the S&P Global plugin in Anthropic's financial-services repository, builds an HTML earnings preview from intermediate files kept in `/tmp/earnings-preview/`. It prescribes a response for each of these situations.

| Situation | What the skill tells Claude to do |
|---|---|
| Base-period earnings per share (EPS) is negative | Show "n.m." for EPS year-over-year (y/y) growth. Otherwise the calculation follows the revenue growth formula. |
| A segment has no row of the same name for the year-ago quarter in `segments.csv` | Mark it "y/y not available". |
| A peer has fewer than 4 forward quarters in `consensus-eps.csv` | Mark its next-twelve-months (NTM) P/E "n/a". With 4 quarters, sum the consensus mean EPS estimates, divide the latest price by that sum, and name the quarters in the appendix. |
| A number, quote, source URL or MCP function call reference appears only in earlier conversation turns | Leave it out. Earlier context may have been compressed or summarized, so such items must come from the files. |
| One of the 11 files is missing or empty at the start of Phase 7 | Stop, tell the user which file failed, and do not generate the report. |

Phase 6 includes four cross-checks. Claude confirms that each segment y/y figure has a real prior-year row, that return base dates match across tickers, that multi-step results re-sum (last-twelve-months EPS against its 4 quarterly values, for instance), and that quotes in `transcript-extracts.txt` are exact copy-pastes and not paraphrases.

When all files load in Phase 7, Claude prints a "DATA FILE VERIFICATION" summary giving each file's line or row count before producing the report.